**What goes into `harness_paths`**

`_state.json.harness_paths` holds the repo-relative paths of the runner script, the grader and any file the eval command executes. It belongs to the saved state of `/claude-api hillclimb`, the workflow that iterates on a Claude app against an eval, and the user names the files. The runner refuses to start if any of them changed since the user last ran it with `--approve-harness`. This gate detects changes only in the files it digests, so the session allowlist for the runner command is the boundary itself.